**Q: Why doesn't the claude-for-manufacturing NCR have a field called `work_order`? I went looking for one and came up empty.**

The name is avoided on purpose. In the NCR contract of the claude-for-manufacturing plugin, which defines the nonconformance report passed from `ncr-writeup` to `root-cause-capa`, the production work order goes in `production_wo`, paired with `production_wo_verbatim`. The contract says the field is never named `work_order`, and its reason is that a maintenance work order is a different record. The `production_` prefix states which kind of work order the report refers to. The field is typed as string or null and marked "Degrades", so it is not among the required identification fields.